**I've been reading through the Loopio plugin's tool names, and it looks like generating answers is split over several tools instead of one. Have I got that right?**

You have. The Loopio plugin for Claude provides four answer-generation tools:

- `start_generate_answer`
- `get_generate_answer_status`
- `get_generate_answer_result`
- `list_generate_answer_sources`

Going by their names, they cover starting a generation, checking its status, fetching its result and listing its sources. Loopio's Claude Marketplace listing describes matching abilities: tracking progress, reviewing results and seeing which content sources the answers draw on. Loopio is an AI-powered RFP and proposal response platform, and the plugin needs an active Loopio subscription.